**Overview: customer-owned storage on Google Cloud Storage for Enterprise Frontier Safeguards**

Enterprise Frontier Safeguards (EFS), a beta feature of Claude Platform, can keep a workspace's Sealed Safety Data in a bucket in your own cloud account. This arrangement is called customer-owned storage. On Google Cloud Storage, the setup opens with two steps in a fixed order. You first review your Google Cloud organization policies, which have to let the setup file create its resources and give Anthropic access to the bucket. You then create the bucket and test it.

The second step has two routes. In the Claude Console, you download a Terraform file, apply it, and test the result. With the Admin API, you register the bucket, download the Terraform file, apply it, and activate the bucket with another API request. The download comes from the Claude Console on both routes.

That file is named `customer-bucket-setup-gcs.tf`. Applying it produces:

- the bucket
- a Cloud KMS key with the `HSM` protection level, which encrypts the bucket
- custom roles
- grants to Anthropic's accounts

The file also gets the bucket ready to hold Transcripts and Safety Cases.

Sealed Safety Data expires through lifecycle rules that belong to the bucket. Each object is deleted after it is 28 days old, and its permanent removal follows at least one day after that.